**When a Zoom Virtual Agent integration should still handle legacy keys**

Backward compatibility is the only reason given for a Zoom Virtual Agent integration to retain a fallback path for legacy keys. Where that compatibility is required, the fallback stays, and where it is not required, the recommendation is to go without one. The advice belongs to the stability strategy in the versioning and drift reference of the Zoom plugin's virtual-agent skill, a partner-built contribution to the anthropics/knowledge-work-plugins repository.